**Surely reviewing every channel's Claude Tag config needs broader rights than one read scope? And why does the Python sample pass no key?**

One scope is enough. An audit of Claude Tag settings needs only `read:claude_tag`.

The key is missing from the code because it sits in the environment. The Python samples create the client with no arguments:

```python
client = anthropic.Anthropic()
```

They expect the `ANTHROPIC_API_KEY` variable to hold the Enterprise Admin API key from the Claude Tag API prerequisites. Store that key there before you run an audit script. The Claude Tag API is in beta, and only Claude Enterprise organizations can use it.